Newly appointed to lead AI adoption at a vaccine developer, a program manager has a long list of requests from different departments and no idea what order to tackle things in. He wants a simple sequence meant for his industry.

Anthropic describes one in its Enterprise AI Transformation Guide for Life Sciences. It says it developed the approach working alongside its customers, calls it proven, and describes it as built for the realities of regulated science. There are three steps:

1. Lay the foundation: build a base of strategy, stakeholder alignment, and governance.
2. Launch a pilot: run carefully chosen pilots that show value quickly while building real expertise.
3. Scale impact: expand successful pilots across the business through structured rollout programs and centers of excellence.

He can sort his requests against these steps, and the guide covers what matters at each one.